When Claude runs `curl` in a support channel to check `status.example.com`, Claude Tag compares the request with the domain entries (allow and block rules for hosts) in the attached Bundles. A match with an allow entry sends the request onward, while a match with a block entry gets it refused. The network layer that does this is Agent Proxy. Only Claude Enterprise organizations can manage the entries through the beta Claude Tag API.